**I assume the Code Simplifier plugin rewrites my whole project every time, and only when I tell it to. Is that right?**

No on both counts. Code Simplifier, an agent offered as a plugin in the Claude plugin marketplace, focuses on recently modified sections of code and makes targeted improvements there. Its listing also says that it works proactively on that recently modified code, so a direct request is not the only way it gets started. Asking is still possible: you can point it at particular files or code sections when you want those reviewed. The listing adds that its targeted improvements preserve all original functionality and behavior.